**Choosing a log by when the failure happened (Docker Compose)**

A problem during the database schema change, which happens ahead of server startup, shows up in the migration log. Anything later belongs to the server log. To see both for self-hosted Claude Managed Agents on Docker Compose, change to the directory containing `docker-compose.yml` and name `migrate` and `cma-server` in a single call:

```bash
docker compose logs migrate cma-server
```